**My understanding is that SpecSheriff has spec changes go to the owners for approval piece by piece, not as one big batch. Correct?**

Correct. The `spec-review` skill in the SpecSheriff plugin, which the Claude marketplace lists for spec-anchored development, describes how to work on the specification with its owners. SpecSheriff specifications are made of nodes, and the process runs one node at a time: a node is drafted, it is shown, and it is approved. The listing says to use `spec-review` whenever a node is drafted or changed, and it names further cases beyond that one.